Halfway through a long compile that Claude started, a firmware engineer's build stops, though nobody interrupted it. She suspects the compiler crashed until she reads the command's result in Claude Code:

```text
Command killed: its output file was replaced or could no longer be verified
```

Claude Code stopped the command itself. It saves each Bash command's output to a file under its temp directory and checks that the path still leads to the file it created, with no symbolic link, extra hard link, or moved directory redirecting it. When that check fails while a command is still running, Claude Code stops the command and reports the line above. The same check produces the `task output swap refused` message.

She should upgrade to v2.1.260 or later if she is on an earlier version, and restart Claude Code with `CLAUDE_CODE_TMPDIR` set to a fresh directory.